**Quickest way to confirm a Claude Tag AWS role works?**

*No permissions attached to the role yet. Can I still check it?*

Yes, the check needs no permissions policy on the role. Make sure `sts.amazonaws.com` is under the connection's **Allowed hosts**, start a new thread in a Slack channel where the connection applies, and ask Claude to run exactly this command and report the HTTP status code:

```bash
curl -sS -o /tmp/resp.txt -w '%{http_code}' 'https://sts.amazonaws.com/?Action=GetCallerIdentity&Version=2011-06-15'
```

A 200 means the sign-in worked. For any other status, ask for the first 200 characters of `/tmp/resp.txt`. Once the check passes, remove `sts.amazonaws.com` from the list. As long as it is there, Claude can send any request to AWS Security Token Service (STS) signed with the role's credentials.